Two different IDs feed two different places when an Azure Kubernetes Service pod authenticates to the Claude API through Entra Workload Identity. The `oid` claim in your Anthropic federation rule takes the Object (principal) ID. The Kubernetes service account annotation, and from it the pod's `AZURE_CLIENT_ID` variable, takes the Client ID. Both belong to a user-assigned managed identity created with `az identity create`, and `az identity show` returns them:

```bash
# Object (principal) ID, for the oid claim
az identity show --resource-group <RESOURCE_GROUP> \
  --name claude-inference-identity --query principalId -o tsv

# Client ID, for the annotation
az identity show --resource-group <RESOURCE_GROUP> \
  --name claude-inference-identity --query clientId -o tsv
```